`memorySyncIntervalMs` in TypeScript, `MemorySyncInterval` in Go, and `memory_sync_interval` in Python are one `EnvironmentWorker` option for self-hosted Claude Managed Agents sandboxes (beta). It fixes the shortest time allowed between two memory store syncs during a session. The default is 15 seconds and the lowest accepted value is 5 seconds. Ten seconds is `10_000` in TypeScript, `10 * time.Second` in Go, and `10` in Python. Lower values shrink the period in which other sessions see stale memories, and they produce more memory store requests.